**Q: I have several different estimates of one market's size. My understanding is that Pitch Agent's pitch-deck skill keeps all of them in the consensus and doesn't drop the extremes. Is that correct?**

Yes, for market size that is correct. The skill's calculation reference, `calculation-standards.md` in Anthropic's anthropics/financial-services repository, defines the size consensus as the full min-max range across all sources, running from the lowest estimate to the highest. Its example uses five estimates: $14.9bn, $18.3bn, $21.1bn, $21.2bn and $22.1bn. The lowest is $14.9bn and the highest is $22.1bn, so the consensus is $15-22bn after rounding to the nearest $1bn. The method applies when source data contains multiple estimates and a stated consensus needs verifying.